**What does the CoinGecko plugin in the Claude marketplace actually do?**

The CoinGecko connector brings live crypto market data into Claude. It is listed in the Claude marketplace on claude.com, where its summary reads: "Live crypto prices, charts, trends, and sector rankings, powered by CoinGecko." In practice, that means Claude can draw on current cryptocurrency prices, chart data, information about what is trending and rankings of market sectors, all supplied by CoinGecko. The marketplace page has an "Add to Claude" link for adding the connector.